The Bajaj Finance connector is listed in the Claude marketplace, where it can be added to Claude. It connects Claude to a user's own Bajaj Finance account. Once the link is in place, the user can check three things by asking in plain language: their loans, their dues and their EMI Network Card (EMI stands for equated monthly instalment, a loan's regular monthly payment). According to the listing, this works without logging into the Bajaj Finance app or website.